**Q: Who checks that what the user typed into an MCP form matches what the server asked for?**

The client does. In the Model Context Protocol (MCP), elicitation lets a server request information from the user, and a form mode request includes a schema describing the expected data. Clients validate the user's response against that schema before returning it to the server.

Take this property from a travel server's `requestedSchema`:

```json
"seatPreference": {
  "type": "string",
  "enum": ["window", "aisle", "no preference"],
  "description": "Preferred seat type for flights"
}
```

The client uses this definition twice: first to build the input control, then to check that the answer is one of the three listed strings before it goes back to the server.